Numbers such as how many suppliers are approved, how many are not confirmed approved, and how many commodities are single source are each reported in a figures block, with the originating table and filter named beside them. The suppliers themselves are laid out by name, ID, approval status, the basis for that status, and any requalification needed, for example "first article and a process audit before production". This is the format of the candidate list that the `supplier-quote-request` skill in the Claude for Manufacturing plugin produces at step 8.